To exempt a command from Claude Code's Bash sandbox whether or not it carries arguments, end its pattern with a space and an asterisk (` *`). For `docker compose`, the result is this entry in `~/.claude/settings.json`:

```json
{"sandbox": {"excludedCommands": ["docker compose *"]}}
```

Those commands then lose the sandbox's limits on writes and network access, and Claude could edit a Compose file before running it unsandboxed. Certain forms, like one following `&&`, may remain sandboxed. The setting that holds such patterns is `sandbox.excludedCommands`.